Grace, an office manager, wants her monthly spending report to show people's names and email addresses, and she asks a developer whether former colleagues can be marked too.

List Effective Spend Limits in the Claude API (`GET /v1/organizations/spend_limits/effective`) supplies this in each row's `actor` object. The endpoint serves Claude Enterprise organizations only, not Claude Console organizations. For a member, the actor has the type `user_actor`:

```json
"actor": {
  "deleted": true,
  "email_address": "email_address",
  "name": "name",
  "type": "user_actor",
  "user_id": "user_01WxYzAbCdEfGhJkMnPqRsTu"
}
```

`user_id` is the user's tagged ID. `name` and `email_address` are null when the account is unavailable or has been deleted, and `name` is also null when no name is set. `deleted` is true only for deleted accounts, so a missing name alone does not prove deletion. The developer should check `type` first, because an actor can instead be a `scoped_api_key_actor`.